**Which kinds of queries is BM25 best for?**

BM25 (Best Match 25) works especially well for technical terms, IDs, and specific phrases. It is a lexical search algorithm, meaning that it matches the literal terms in a query, and it gives more weight to terms that are rare across your documents. An incident number such as "INC-2023-Q4-011", the example in the Claude Academy course "Building with the Claude API", suits it because the ID might appear only once and so scores as highly important. For conceptual questions in a RAG pipeline, run it alongside semantic search, which uses embeddings to handle context and meaning.